Amplitude's rate limits on its REST APIs apply per project and affect the Claude Tag Amplitude connector's API key route. There is a cap on concurrent requests and an hourly budget, in which queries spanning more days or more segments cost more. Claude's queries draw on the same budget as the project's other API clients. When Claude reports a rate-limit error (HTTP 429) from Amplitude, narrow the date range, drop a group-by, or ask again later. Amplitude's Dashboard REST API documentation lists the current limits.